**Revenue Analysis and Profitability Analysis compared**

The earnings update template used by the earnings-analysis skill in Anthropic's anthropics/financial-services repository places its Detailed Results Analysis on pages 2-3, after the page 1 Earnings Summary and before Key Metrics & Guidance on pages 4-5. Those two pages hold one page on revenue and one on profitability. In the tables, Q[X] is the quarter being reported and Q[X-3] is three quarters earlier; YoY means year over year and QoQ means quarter over quarter.

| | Revenue Analysis | Profitability Analysis |
|---|---|---|
| Length | 1 page | 1 page |
| Topics | Explanation of the total revenue beat or miss; breakdown by segment, geography or product; YoY and sequential trends; comparison to guidance, if provided | Gross margin drivers and trends; operating margin; below-the-line items such as interest and tax; EPS reconciliation of adjusted versus GAAP |
| Table | Quarterly Revenue Progression | Margin Analysis |
| Rows | Total revenue and segment revenue | Gross, operating and net margin |
| Periods | Q[X-3] to Q[X] | Q[X-3] to Q[X] |
| Change columns | YoY and QoQ, in percent | YoY, in basis points |

Both tables span the same four quarters, but only the revenue table has a QoQ column. The margin table is followed by a Key Drivers list in which positive drivers are marked + and negative drivers are marked -.

The template asks for 2-3 charts across these two pages, drawn from quarterly revenue progression, quarterly EPS progression and margin trends. Pages 4-5 get their own 2-3 charts, which cover key metrics trends, guidance versus Street (analyst) estimates, and revenue by segment or geography.